On the launch checklist for a wedding-planning assistant, the storage item gets ticked as soon as the bucket's status reads **Active** in the Claude Console. That tick comes too early.

The bucket is customer-owned storage, the Enterprise Frontier Safeguards (EFS, in beta) option that keeps a workspace's Sealed Safety Data in the customer's own Amazon S3 bucket. It can show as **Active** in **Storage destinations** before the workspace's change takes effect, so **Active** doesn't mean that objects are arriving. In the Admin API, the `active` status doesn't show it either.

A better checklist item looks inside the bucket. Send test requests with no sensitive data until new objects arrive under `slab/` or `safeguards-data/slab/`, then wait 10 more minutes. If another workspace already sends data to that bucket, ask the Anthropic account team before sending real traffic.